# Code review: latency in a Claude API research agent

**Summary of the change under review.** The agent loop looks up a customer record, searches several indexes, researches three unrelated topics and writes a report. The author asked where time could be cut.

**Comment 1: too many model calls.** The first turn only fetches a record that the application already holds. Prefetch it into the request. The search tool returns small pages, so Claude needs several calls to read them; returning more per call would remove some. Fixed steps can move into code, and programmatic tool calling is another lever for a loop with many calls. Two cautions apply: a prefetch can delay the first visible output, and bigger pages add input tokens.

**Comment 2: tools run serially.** The index searches are independent and read-only. Run them concurrently, start each one as its call finishes streaming, cache repeated calls and add timeouts. The custom export tool takes minutes, which makes it a candidate for async tools. Keep the tool that updates records out of the concurrent group, since it has side effects and a required order. The near-instant date lookup isn't worth changing.

**Comment 3: independent subtasks wait in line.** The three topics could go to subagents running side by side, each with its own model and effort setting. Expect that cost may rise, because every subagent reads its own context and requests sent together don't share a prompt cache.

**Comment 4: long visible output.** Reduce output tokens first: specify an output shape, use structured outputs and drop commentary between tool calls. Faster output comes after that, through Fast mode, which costs more, or a different model. A shape can cut content the report needs, and shorter replies in an agent change what happens next.

**Requested before merge.** Submit each change separately, with timings and eval results.